**Reach assessment: how far can one assumed EFS role go?**

A useful way to review the Enterprise Frontier Safeguards (EFS) CloudFormation template for a customer-held Amazon S3 bucket is to take one role session at a time and mark its limits.

**A session of the ingest role.** It can store retained data with `s3:PutObject`, and manage uploads with `s3:AbortMultipartUpload` and `s3:ListMultipartUploadParts`, in `slab/`, `media/`, `safeguards-data/slab/` and `safeguards-data/media/`. All of this comes from `WriteSlabAndMedia`. Getting objects, listing the bucket and touching `slab-manifest/` are outside its grants. Although `EncryptThroughS3` includes `kms:Decrypt` next to `kms:GenerateDataKey`, the grant on `RetentionKey`, the bucket's KMS key, works only when `kms:ViaService` equals `s3.${AWS::Region}.${AWS::URLSuffix}`.

**A session of the verify role.** "Test setup" and later checks run as `anthropic-efs-${RoleDigest}-verify`. Its `ProbeUnderVerifyPrefix` statement has five actions (`s3:PutObject`, `s3:GetObject`, `s3:GetObjectVersion`, `s3:DeleteObject` and `s3:DeleteObjectVersion`) but only two locations, `verify/*` and `safeguards-data/verify/*`. It also reads the bucket configuration. In the inventory folders it can get `manifest.json` and `manifest.checksum` and no other file.

**A session of the maintenance role.** It can read whole reports under `inventory/` and `safeguards-data/inventory/` but has no grant to write them. The `s3.amazonaws.com` service delivers them, provided that the source account is the bucket's own, the source ARN is the bucket, and the ACL is `bucket-owner-full-control`. Its key statement, `EncryptAndDecryptThroughS3`, gives `kms:GenerateDataKey` and `kms:Decrypt` through S3 only.

**A session of the read role.** `DecryptThroughS3` gives it `kms:Decrypt` alone, under the same S3 condition.